**The validation script in plan-validate-execute Agent Skills**

The validation script is the key ingredient of plan-validate-execute, the Agent Skills pattern for batch or destructive operations. Its job is to check the agent's structured plan against the source of truth before execution. In the PDF form filling example, `validate_fields.py` compares the plan `field_values.json` with `form_fields.json`, confirming that every field name exists in the form, that types are compatible, and that required fields aren't missing:

```bash
python scripts/validate_fields.py form_fields.json field_values.json
```